A developer running a daily technology news digest is estimating costs. Each answer arrives with many source links, headlines and quoted snippets, so her spreadsheet adds their length to the token estimate, and she is considering ways to get fewer of them.

The digest uses the web search tool on the Claude Messages API, where those items are citation fields. Three fields of each `web_search_result_location` citation are left out of token accounting: `cited_text`, `title` and `url`. They add nothing to input token usage and nothing to output token usage.

She can therefore remove those three fields from her spreadsheet's token estimate and read the actual counts from `usage.input_tokens` and `usage.output_tokens`. Searches remain a separate cost: web search usage is charged on top of token usage, and the response reports the number of searches in `usage.server_tool_use.web_search_requests`.